Tolerant handling of a slightly misnamed tool call from Claude Sonnet 5.5 comes in two forms, and the harness (the code that runs the model's tool calls) picks one. The first is to accept the call, wrong letter case included, provided the match is unambiguous: `bash` maps to a declared `Bash`. The second is to send back a `tool_result` with `is_error: true` whose content gives the exact name expected. Claude Sonnet 5.5 usually fixes the call on its next turn.